Suppose a colleague publishes a new version of a Claude skill without going through Terraform, although Terraform manages that skill. What happens on the following apply? The files declared in the configuration's `file` blocks get published once more. This is the documented behavior of the Anthropic Terraform provider's `anthropic_beta_skill` resource, the beta version of `anthropic_skill`, when a version has been published outside Terraform.